Remove User is the endpoint in Anthropic's organization API that removes a member from the organization. It uses the DELETE method with the member's user ID in the path:

```
DELETE /v1/organizations/users/{user_id}
```

The call does not succeed in every case. If the user is the organization's only member, it fails with the `cannot_remove_last_member` error, and another member has to be added first.